**Q: How does the email-agent demo tell one piece of stored UI data from another, and can I put anything I like in it?**

The UI State and Components Specification for the email-agent demo (anthropics/claude-agent-sdk-demos) gives each UI state instance a state ID, which is a unique identifier for that instance. Two example IDs are "financial_dashboard" and "task_board:session123".

The contents are not free-form. An instance holds a strongly typed data object that conforms to the type of its template, the TypeScript file that defines that kind of state. The financial dashboard template, for instance, uses a `FinancialDashboardState` interface with `expenses`, `income`, `categories` and `monthlyTotals`, so data stored for that state has to match that shape.